**Code review: caching in a Python chat loop on the Messages API**

The pull request calls Claude Opus 5.5 through the Anthropic Python SDK. The author wants prompt caching, which spares Claude from rereading earlier turns. Follow-up turns currently run this code:

```python
messages[0]["content"] = messages[0]["content"].strip()

response = client.messages.create(
    model="claude-opus-5-5",
    max_tokens=4096,
    system="You are a helpful assistant that remembers our conversation.",
    messages=messages,
)
```

**Comment 1, blocking.** The first line can alter a message that has already been sent. The API reads from the cache only when the earlier messages match exactly, so resend the history exactly as it first went out. Do any cleanup before a message is sent for the first time.

**Comment 2, blocking.** This call has no `cache_control`. Setting it on the opening request isn't enough, because the API keeps no settings from earlier requests.

**Comment 3, on your proposed fix.** You suggested marking the first user message by hand. A `cache_control` marker ends the cached text, and the API caches from the start of the request up to it. Later turns land after that fixed message, which leaves the newest messages uncached. Use automatic caching, where the field sits at the top level and the API moves the marker to the end of each request:

```python
response = client.messages.create(
    model="claude-opus-5-5",
    max_tokens=4096,
    cache_control={"type": "ephemeral"},
    system="You are a helpful assistant that remembers our conversation.",
    messages=messages,
)
print(response.usage)
```

The `print` line shows the cache token counts, which will let us verify the change.

**Comment 4, optional.** Our system prompt is constant. It can carry a marker of its own, with automatic caching covering the conversation that follows it.